**Can my Claude Code status line show how much a session has cost so far and how long it's been running?**

Yes. The status line is a customizable bar at the bottom of Claude Code that runs a script you configure. Claude Code passes JSON session data to that script on stdin and displays whatever the script prints. Two fields in that JSON give you what you want: `cost.total_cost_usd` holds the session's estimated cost, and `cost.total_duration_ms` holds the elapsed time. Read both, format them, and print them. A minimal Bash version with `jq`:

```bash
#!/bin/bash
input=$(cat)
COST=$(echo "$input" | jq -r '.cost.total_cost_usd // 0')
DURATION_MS=$(echo "$input" | jq -r '.cost.total_duration_ms // 0')
printf '$%.2f | %ds\n' "$COST" $((DURATION_MS / 1000))
```

The cost figure is an estimate.